An administrator, Gareth, is preparing a slide on how well the automated comments on his company's GitHub pull requests catch bugs. A developer hands him a result of three of four bugs caught, produced in a terminal session.

That figure came from `/eval-builder` in Claude Code (public beta, v2.1.346 or later, Claude subscription), and it describes something different. Its scores, recall for known bugs caught and noise for comments on pull requests with no known bug, are for the `/code-review` command. The Code Review service, which comments on pull requests on GitHub, runs its own review, so its results can differ.

Gareth should label the number as a `/code-review` score. The two are still connected through `REVIEW.md`: the managed Code Review service reads the same file, so a rule merged into the default branch can change its reviews too.